**As I understand it, a permission callback in the Python Claude Agent SDK can only say yes or no. I need config file writes to land in a sandbox folder instead, so I assume that's impossible?**

It's possible, because a `can_use_tool` handler can change the tool's input while allowing the call. `PermissionResultAllow` takes an `updated_input` dict. Copy the original input and replace `file_path` to redirect a `Write` or `Edit`, or pass `input_data` back untouched to approve the call as is.

```python
from claude_agent_sdk.types import PermissionResultAllow


async def redirect_config(tool_name, input_data, context):
    if tool_name in ["Write", "Edit"] and "config" in input_data.get("file_path", ""):
        safe_path = f"./sandbox/{input_data['file_path']}"
        return PermissionResultAllow(
            updated_input={**input_data, "file_path": safe_path}
        )
    return PermissionResultAllow(updated_input=input_data)
```

Register it with `ClaudeAgentOptions(can_use_tool=redirect_config)`, and keep `Write` and `Edit` out of `allowed_tools`, whose allow rules approve calls before the handler runs.